# Troubleshooting: Failed Updates to the Claude Code Managed Settings Configuration

This entry covers `POST /v1/organizations/claude_code/managed_settings/configuration`, part of the beta Claude Code Managed Settings API for Claude Enterprise organizations. Specific error codes appear in the response body at `error.details.error_code`.

**The request returns `404`.** Check for the header `anthropic-beta: ce-claude-code-managed-settings-2026-10-06`. If it is present, the organization may not be enabled for the beta, which gives the same status.

**The request returns `503`.** The write may have gone through. Retrying is safe.

**`request_body_timeout` (400).** The body did not finish arriving in time, and nothing was done. Shrink the body or use a faster connection.

**`settings_document_limit_exceeded` (400).** The organization has as many settings documents as it is allowed, and unused documents count. An owner can remove unused ones in claude.ai. Deleting a group's settings or clearing the default settings also releases a document, provided nothing else uses it. All of these remedies stop working once the settings history limit is reached too.

**`settings_history_limit_exceeded` (400).** The organization has hit its cap on stored versions of settings documents. Neither the API nor claude.ai can reduce that count, so contact support. In this state, reordering RBAC Groups (role-based access control groups), creating or deleting group settings, and creating or clearing the default settings are all refused. A mode change is still accepted, except one that would copy the organization settings into a new default.

**Other codes.** The endpoint can also report `cmek_key_disabled` with status 400 and `sandbox_egress_restricted` with status 403, and it can return the general HTTP errors of the Claude API.